The `/apollo:prospect` skill in the Apollo plugin for Claude Code and Cowork carries a credit warning at its lead enrichment step. It reads: "Tell the user exactly how many credits will be consumed before proceeding." The warning applies before Claude calls `mcp__claude_ai_Apollo_MCP__apollo_people_bulk_match` to enrich the top leads, so the user sees the figure ahead of the call.